# Porting guide: `wag` credential fields across SDK languages

A team that provisions Claude Managed Agents credentials from several languages meets the same fields under different spellings. This guide covers credentials of type `wag`, used for workload authorization grants (beta), which let an agent call an MCP server under its own identity.

| API name | Java | PHP | C# | Go |
| --- | --- | --- | --- | --- |
| `mcp_server_url` | `mcpServerUrl` | `mcpServerURL` | `McpServerUrl` | `MCPServerURL` |
| `aud_tenant` | `audTenant` | `audTenant` | `AudTenant` | `AudTenant` |
| `display_name` | `displayName` | `displayName` | `DisplayName` | `DisplayName` |

C# and Go also capitalize `Scope`, `Metadata`, `Auth` and `Issuer`.

The limits on each field are:

- **Server URL:** 2,047 characters at most, default port, a public ASCII hostname without a trailing dot, and neither username nor password. It can't lead to an MCP tunnel.
- **Scope:** no more than 16 OAuth scope values within 512 characters, leaving out any scope that Anthropic reserves.
- **Audience tenant:** 256 printable ASCII characters at most, with no spaces. The audience is the authorization server receiving the grant and the tenant is your account there. Because your issuer is the same across all your accounts, this field lets the server issue the token for the right one.

Checking these values before creation saves work, because all three sit inside `auth`, which can't be modified afterward. Update logic should send only the display name and metadata. For anything in `auth`, the ported code has to record the existing values, archive or delete the credential, and create another. The order matters: once archived, a `wag` credential reports no value for its scope, audience tenant or issuer.